# Conventions shared across the Asana REST API

The reference in the asana-api skill, part of Anthropic's claude-tag-plugins repository, describes several conventions that apply across Asana's endpoints.

The first is the `data` envelope, a wrapper object around every payload. Reads return `{"data": ...}`. Writes send `{"data": {...}}` and get the result back under `data`. An error has no `data` and takes the shape `{"errors": [{"message","help","phrase"}]}`. A caller should therefore read `.data` or check `.errors`, never the top level.

Identity is the second convention. Each resource is referenced by a string called its `gid`, not by its name, and the legacy numeric `id` is gone. A name is resolved to a gid through the list endpoints for workspaces, projects, users and tags. For the authenticated user, most user-valued parameters accept the literal `me`, as in `assignee=me`.

Responses are compact by default, carrying only `gid`, `name` and `resource_type`. The `opt_fields` parameter expands them. It is a comma-separated list that uses dot-notation for relations, such as `assignee.name` or `memberships.section.name`, and offers an `(a|b)` group operator. A GET carries it in the query string, while a POST or PUT nests it under an `options` object beside `data`. Setting `opt_pretty=true` indents the JSON and is for development only.

Dates and text have fixed formats. `due_on` and `start_on` are dates written `YYYY-MM-DD`, whereas `due_at` is an ISO 8601 timestamp. `completed_since` and `modified_since` take ISO 8601 or the literal `now`. Rich text goes in `html_notes` for tasks and `html_text` for stories (a task's comments and activity), using Asana's restricted HTML subset inside a single `<body>…</body>`. Plain `notes` and `text` are unformatted.